After years as a data analyst, Mei has started writing more production code, and colleagues keep mentioning an AI tool they run from the command line. She has watched scattered clips online but still cannot say what it is, how it operates, or what a normal working session with it looks like. She wants one organized starting point.

Claude Code 101 is that starting point. It is the introductory Claude Academy course on Claude Code, Anthropic's agentic coding tool that lives in the terminal. The course covers three things: what Claude Code is, how it works, and the core workflows for getting real work done with it. Those match Mei's questions one for one, so she can take Claude Code 101 first and move to more specialized material afterward.